**Retrieve a Memory Version (Amazon Bedrock, beta)**

Retrieve a Memory Version is the beta Amazon Bedrock endpoint in the Claude API reference that fetches one specific memory version. Its method is GET, and its path holds two identifiers:

```
GET /anthropic/v1/memory_stores/{memory_store_id}/memory_versions/{memory_version_id}
```

The first placeholder, `{memory_store_id}`, stands for the memory store. The second, `{memory_version_id}`, stands for the version being requested. Removing the final segment gives the path of List Memory Versions, which is also a GET endpoint.